# Connector Request Blocks in Anthropic's beta organization API

A Connector Request Block is an organization-level record in Anthropic's beta organization API that blocks a single directory connector for that organization. Each block concerns exactly one connector, and the API addresses it by that connector's `directory_connector_id`, which is appended to the collection path `/v1/organizations/connector_request_blocks`.

Two read operations are available. List Connector Request Blocks works on the collection path and returns the organization's blocks in order of when they were set, beginning with the most recent. Get Connector Request Block works on the per-connector path and retrieves the organization's block for the one directory connector named in the URL.

```
GET /v1/organizations/connector_request_blocks
GET /v1/organizations/connector_request_blocks/{directory_connector_id}
```

Creating a block uses the same per-connector path with a different method. The Set Connector Request Block endpoint is a POST:

```
POST /v1/organizations/connector_request_blocks/{directory_connector_id}
```

Setting a block does not depend on member demand. The endpoint blocks the directory connector for the organization whether or not any member has asked for it, so a connector with no requests at all can be blocked in the same way as one that members requested.

The choice between the two read endpoints follows from the question being asked. A caller who wants an overview of everything the organization has blocked uses the list endpoint, where the latest blocks come first. A caller who already knows the `directory_connector_id` and cares only about that connector uses the get endpoint.